**Where did my hand-tuned instructions go?**

A channel member adjusts how Claude should respond in Slack, and the next morning the adjustment is gone. A nightly job that resends the same setting would explain it, since the job's change came afterward. Redoing the edit by hand in Slack or claude.ai would override the job's value in turn, until the job runs again. The job in this case calls the Claude Tag API (beta, Claude Enterprise only), where the later change to a setting wins.